Ingrid builds an internal chart of how staff at her architecture firm sign in to Claude. Recent email-link sign-ins are labeled correctly, but when she loads older history, her parser throws a missing-key error.

She is reading `auth_method` on the `magic_link_login_succeeded` activity from Anthropic's Compliance API feed, `GET /v1/compliance/activities`. That activity records a user signing in with a magic link email, and `auth_method` gives the method the user used to authenticate. Its value is "magic_link", "unspecified" or null. The field is optional, and it may be absent on activities recorded before it was introduced, which would explain the older rows.

Her parser therefore has four cases to handle: the two strings, null, and no key at all. Since the activity's `type` already marks a successful magic link sign-in, she can count those sign-ins by `type`.